# Reviewer's Checklist: Does the Brief Explain Why Deals Are Lost?

This checklist draws on the competitive-brief skill, which Anthropic publishes in the product-management plugin of the anthropics/knowledge-work-plugins repository. It is meant for checking a draft competitive brief.

**Has each common win/loss pattern been considered?** The skill names six.
- Does a competitor have a dealbreaker capability that we lack? That is a *feature gap*.
- Does it integrate with tools the buyer already uses? That is an *integration advantage*.
- Does its pricing model suit the buyer better? That is *pricing structure*.
- Did the buyer keep its current product because switching costs too much? That is *incumbent advantage*.
- Did a better demo, faster response or more relevant case studies decide the deal? That is *sales execution*.
- Did the buyer pick the safer or better-known option? That is *brand/trust*.

**Does the draft assume that a pricing loss means the rival was cheaper?** The skill says this is not always so. Sometimes the fit of the model, per-seat versus usage-based for example, is what decided it.

**Are competitor strengths stated honestly?** A brief that dismisses competitors is useless, in the skill's judgment.

**Is the draft written from the customer's side?** It should cover what matters to customers, not what matters to product teams. Architecture elegance is the skill's example of something customers do not care about.

**Were customer reviews read?** The skill calls them "gold" because they show what real users love and hate without the filter of marketing.

**Were job postings checked?** The skill considers them underrated intelligence, noting that a competitor hiring ML engineers is signaling a strategic direction.